**After the pr-review-crew demo finishes, how do I see why some findings got dropped? I'm also curious what it does when someone pushes again.**

Running `python demo.py` for the claude-quickstarts pull request review crew names an output folder. That folder holds `report.json`, which lists every finding and why it stood or not.

To see how the crew reviews a second push to the same pull request, pass that folder back in place of `FOLDER`:

```bash
python demo.py --later FOLDER
```

Both demo commands accept `--setup`, which picks one of the crew's setups, such as `cheap` or `thorough`.